**Conventional schedules compared with etoro's results using Claude**

Anthropic's case study of etoro, the multi-asset trading and investing platform, sets four projects against estimates of how long each would otherwise have taken. The baselines are etoro's and the case study's claims.

| Project | Conventional estimate | Reported result |
|---|---|---|
| Mobile app rebuild | Years | Months |
| etoro Edge desktop platform | More than a year | Refined from May to a July launch |
| Internal agent platform | Years before Claude | Ten weeks |
| "Know better" rebrand | 6+ months | Ten weeks |

The mobile app carried a heavy history, as the original represented roughly 500 years of engineering work. A small hybrid team of engineers and Claude moved it to a modern React Native stack and shipped the complete replacement on time, with most new code written with Claude Opus 4.8. CEO Yoni Assia called it the best app etoro has built.

Edge is a customisable workspace where active traders monitor markets, research, trade, and manage portfolios. According to etoro, all of its code was written by AI, with engineers overseeing every change.

The platform behind etoro's internal agents was taken from its first line of code to company-wide production by one engineer pair-programming with Claude. At peak, ten releases shipped in nineteen days.

The rebrand covered more than 22 websites plus localized work, all of which had to be compliant in every territory. The case study separately notes that a rebrand at that scale typically takes well over a year.

Speed mattered because etoro's whole 2026 plan would have taken years on a normal schedule. A company built on early moves in social investing and crypto would then have reached AI late.